A support engineer named Tunde hears that a vendor received a reminder at the wrong address after someone clicked a chat button. He wants to know which values the button used and what came back.

In the Actions Specification (v2) of the email-agent demo (anthropics/claude-agent-sdk-demos repository), each run of a one-click action writes a log entry with `timestamp`, `instanceId`, `templateId`, `sessionId`, `params`, `result`, `duration` and `error`:

```json
{
  "timestamp": "2025-01-06T10:30:45.123Z",
  "instanceId": "act_abc123",
  "templateId": "send_email",
  "sessionId": "session_xyz",
  "params": {
    "to": "vendor@acme.com",
    "subject": "Payment Reminder",
    "body": "..."
  },
  "result": {
    "success": true,
    "message": "Email sent successfully",
    "data": { "messageId": "msg_456" }
  },
  "duration": 1250,
  "error": null
}
```

The parameters themselves, here an email's `to`, `subject` and `body`, are recorded in the log file, so Tunde reads the recipient from `params`. The outcome sits in `result` as `success`, `message` and `data`. In this successful run, `error` is null.